`builtinBrowserEnabled` ("Allow the built-in browser") is a boolean key of Claude Desktop on third-party (3P) deployments, false by default and available since version 2.2553.0. In the Admin Console it is set automatically. It allows a browser in the app where users and Claude can open and work with web pages, and site sign-ins stay on the device until cleared. The app checks the addresses of public sites that open or are framed in the browser, with the query removed, against Anthropic's site safety list on `releases.claude.com`.